To make tampering with a record detectable, an operator can allow only appends and, after each growth, sign a statement whose Merkle tree hash commits to all entries up to then. Whoever saves such a statement, called a checkpoint, can later demand proof that everything it covered is still present, unchanged and in order. The Go module checksum database and Certificate Transparency rely on this technique, known as a transparency log. Claude Platform applies it to Access Transparency events as a beta feature.